**Briefing: Confirmation Gates in the `quickdesign` Skill**

*Subject:* where Claude pauses for the user when it drives the `quickdesign` media-generation CLI under the skill published in anthropics/claude-plugins-community.

*Principle.* Auto mode reduces friction for low-cost, reversible work such as file edits, research and planning. Paid AI generation is neither low-cost nor reversible, so the skill keeps its gates before credit spending in place even in auto mode.

*Plan summary.* Before any video generation, Claude presents Type, Model, Duration, Cost and Script. Normal mode requires an explicit "go" from the user. In auto mode Claude proceeds at once but leaves the plan visible above the bash call, so that the user can kill the task before the spend completes. The plan always precedes the bash invocation and never follows it.

*Reference approval.* A Nano Banana image edit that will feed Seedance R2V (the reference-to-video model) is shown to the user first, and Claude waits for visual approval. Auto mode does not compress this gate. The skill puts a Banana edit at about 12 credits and a Seedance video at about 250-500 credits, and it states that a wrong reference auto-chained "burns 50× the cost."

*Form of the question.* Choices such as the model picker, transition style, resolution, or approve / regenerate / cancel on a Banana edit go through the `AskUserQuestion` tool as a structured option list, not free-form prose. Claude's recommendation comes first, marked `(Recommended)`.

*Speech or silence.* "UGC video" can mean a spoken creator clip, script-driven with voice and lip-sync, or a motion-only beat such as an OOTD (outfit of the day) reveal, b-roll, or animated stills with text overlays added in post. The skill treats both as legitimate formats and tells Claude to surface the choice instead of silently settling on one.